`package-usage`, a skill in the Pulumi plugin for Claude, tracks which stacks across a Pulumi organization use a specific package and at what versions. Its scope is the organization's stacks taken together. The uses given in its description include cross-stack audits and identifying package versions that are outdated or unmaintained across many stacks.